D&B Risk Analytics, a Claude plugin from Dun & Bradstreet, lists four screening tools: `RAScreeningEventsTool`, `RAScreeningMatchesTool`, `RAScreeningSubjectsTool` and `RAScreeningAlertsTool`. Its tool list also contains `RADnBAlertsTool` and `RANotificationsTool`. Dun & Bradstreet's description of the plugin names screening and alert triage among the risk workflows that teams can execute with it.